A real-estate newsletter tool streams Claude's drafts to editors and archives each finished draft afterward. Its Go code keeps a string buffer and a handful of variables to piece the reply back together from the incoming events.

The Anthropic Go SDK replaces that bookkeeping with `message.Accumulate(event)`. The program declares an empty `anthropic.Message{}` before reading the stream, then calls `Accumulate` once for every event inside the `for stream.Next()` loop. Each call folds that event into the message. It also returns an error, which the code should check every time.

```go
message := anthropic.Message{}
for stream.Next() {
	event := stream.Current()
	err := message.Accumulate(event)
	if err != nil {
		panic(err)
	}
}

if stream.Err() != nil {
	panic(stream.Err())
}
```

In this snippet, `stream` comes from `client.Messages.NewStreaming`. Once the loop ends without error, the tool reads the assembled draft from `message.Content` and archives it.